`listen.public_url` is the Claude apps gateway setting that, on Kubernetes, is set to the hostname of the Ingress, which is also where TLS terminates. Two HTTP endpoints on the gateway serve the cluster's health probes, and each has its own role:

* `GET /readyz` is the target of the readiness probe.
* `GET /healthz` is the target of the liveness probe.

An operator writing the Deployment manifest configures both probes against these paths.